A cautious partner at a litigation boutique does not want to load client files into a tool before seeing what it produces, and he insists on checking every claim against where it came from. The artifacts in the Claude for Legal gallery, which are interactive tools shared in Claude, are set up for that order of work. Every one opens with an example, so he can watch how the work comes together before adding his own data and connectors. Each answer or output links to its source. Anthropic describes the division of labor in three steps: the legal professional supplies the documents and sources, Claude does the first pass, and a lawyer then applies their judgment to what comes back.